**We launch Claude Code through a wrapper script that injects flags right after `claude`. Will those flags apply to Remote Control server sessions?**

They won't. A global `claude` flag that appears before `remote-control`, whether you typed it or a wrapper script added it, isn't carried over to the sessions the server creates. What happens to the server itself depends on the flag. With some, such as `--verbose` or `--model`, it still starts:

```bash
claude --verbose remote-control
```

With any other flag in that position, the server doesn't start, so check what your wrapper adds if launches are failing. When the goal is to pass a settings file, put `--settings` after `remote-control`, which requires Claude Code v2.1.321 or later.